**Q: Our tools aren't connected yet. What does each task in Anthropic's knowledge-work-plugins sales plugin actually run on in the meantime?**

Each task has a fallback when nothing is connected. Call summaries and follow-ups work from notes or a transcript that you paste. Pipeline reviews and forecasts work from a pipeline export that you upload. Account research and outreach drafts both draw on web search and the context you provide. For call prep, you describe the meeting.

Two tasks hand the last step to you. For CRM updates, the plugin gives you a checklist to apply by hand. For booking meetings, it gives you a draft invite that you send yourself.